# The Claude Code plugin manifest: location, name and version

A Claude Code plugin describes itself in a configuration file called the manifest, `plugin.json`. The manifest reference in the plugin-structure skill of the plugin-dev plugin (in the anthropics/claude-plugins-official repository) gives it one required path: `.claude-plugin/plugin.json`, inside a `.claude-plugin/` directory at the plugin root. According to that reference, Claude Code will not recognize a plugin that lacks this file in the correct location.

Inside the manifest, the `name` field is required. It is a string in kebab-case, meaning lowercase words joined by hyphens, such as `"test-automation-suite"`. The name is the plugin's unique identifier and has three uses: Claude Code identifies the plugin by it, conflicts with other plugins are detected through it, and it can optionally namespace commands.

Several rules constrain the value. It must be unique across all installed plugins. Only lowercase letters, numbers and hyphens are allowed, so spaces and special characters are excluded. The first character has to be a letter, and the last has to be a letter or a number.

The `version` field can be omitted, in which case it defaults to `"0.1.0"`. When present, it is a string in semantic versioning format, MAJOR.MINOR.PATCH:

```json
{
  "name": "test-automation-suite",
  "version": "2.1.0"
}
```

Pre-release versions add a suffix to those three numbers. An alpha release looks like `"1.0.0-alpha.1"`, a beta release like `"1.0.0-beta.2"`, and a release candidate like `"1.0.0-rc.1"`.